A test script for a greenhouse climate advisor turns off the team's key in Google Cloud KMS, waits thirty seconds, calls Claude, and expects an error. The call succeeds, and the test is marked broken. The expectation is what's wrong. The key is a customer-managed key (CMEK), which Anthropic uses to encrypt the data of the Claude Platform workspace it's attached to. After such a key is revoked or disabled, requests to that workspace start failing up to an hour later, so a success at thirty seconds is within the normal window. This holds only once the key has taken effect, and on a workspace that was already serving traffic when the key was attached, taking effect can need up to a day. The test should run against a workspace whose key is in effect and keep polling for the full hour.